Because an agent is non-deterministic, one attempt at a prompt is weak evidence, so Claude Code's `claude plugin eval` gives each case three runs by default. Every run earns the fraction of graders that passed, with weights applied if any are set, and those run scores are averaged into the case's score. With unweighted graders and the default bar of `1.0`, one failed grader in one run pulls the mean below passing. The option that controls this bar is `--threshold`.